A tutoring marketplace asks Claude to end its replies with a line like "ACTION: book lesson, Tuesday", which a regular expression then picks apart. The pattern breaks whenever the wording shifts. A colleague suggests "function calling", and the developer wonders what Claude Platform offers under that name.

On Claude Platform, function calling and tool use are two names for one feature. It lets Claude call functions that the developer defines or that Anthropic provides, and it is how an application connects Claude to external tools and APIs. For the booking step, the developer passes a tool with a `name`, a `description` and an `input_schema` in the `tools` list of a Claude API request. Claude returns a structured `tool_use` block, and the application runs the booking from it. Anthropic-provided tools such as `web_search` go in the same `tools` list.